Only one component of a bus-schedule assistant should talk to Claude: the worker that runs as the IAM role `inference-worker`. Its developer needs to state which AWS tokens count as coming from that worker.

In Workload Identity Federation, a federation rule decides which AWS-signed tokens are accepted for Claude API access. For tokens from STS `GetWebIdentityToken`, the rule's `match` object checks two values:

```json
"match": {
  "subject_prefix": "arn:aws:iam::123456789012:role/inference-worker",
  "audience": "https://api.anthropic.com"
}
```

`subject_prefix` is matched against the token's `sub` claim, which holds the calling role's ARN in the form `arn:aws:iam::<account>:role/<role-name>`. `audience` is the audience that the worker passes to `GetWebIdentityToken`; in Python with `boto3` that argument is `Audience=["https://api.anthropic.com"]`. The developer substitutes her own account number and keeps the exact role ARN, since a rule should be as specific as the workload allows.